`.with_raw_response` and `.with_streaming_response` both expose the HTTP response in the Anthropic Python SDK, but they read the body on different schedules. With `.with_raw_response`, the full body is read when you make the request. The exception is a method that streams its result, as with `stream=True`. With `.with_streaming_response`, reading waits until you call a method such as `.read()` or `.iter_lines()`. Neither name refers to streaming Claude's output as events, which the SDK offers as a separate feature.